Ultracode is a Claude Code setting that switches on automatic workflow orchestration. While it is on, Claude plans a dynamic workflow, a script that coordinates many subagents, for each substantive task without waiting to be asked. Since v2.1.284 it works at whichever effort level the session runs at. Turn it on at the prompt:

```text
/effort ultracode
```

That command lasts for the current session only, and `/effort ultracode off` reverses it. To have all sessions begin with the feature on, set the `ultracode` setting.